How much code was written or deleted through Claude Code is reported as two separate numbers in the Claude platform's beta organization Analytics API. Removed lines are counted in `removed_count`, and added lines are counted in `added_count`. Additions and removals are kept apart rather than merged into a single figure. Both numeric fields belong to the object named `BetaAnalyticsLinesOfCode`.